Thinking cannot be turned off for Claude Fable 5, and that is why Anthropic reported thinking-enabled numbers in August 2026, unlike its November 2025 results, which ran without extended thinking. Fable 5, Opus 5 and Sonnet 5 used adaptive thinking at medium effort. Claude Opus 4.5 lacks support for adaptive thinking and used extended thinking instead. These settings applied to Anthropic's initial evaluation of prompt injection attacks in the browser, reported in its Claude in Chrome announcement.